**Q: I use GoHighLevel for my agency. Is there a way to handle my task list from Claude instead of clicking around in the app?**

Yes. Task Manager for GoHighLevel is a plugin listed in the Claude marketplace (claude.com/marketplace/plugins) that runs your GoHighLevel tasks from the chat. Through it you can get a plan for today, see overdue and open tasks by person, create new tasks from plain words, set new dates and mark tasks as done. Project boards are covered too, with one condition: Project Management has to be turned on in your GoHighLevel location.